**How does Crunched's CEO describe what the company is doing?**

Philip Borge, CEO and co-founder of Crunched, summed it up in Anthropic's case study on the company: "We're fundamentally changing how power users work in Excel." He went on to describe the method as "Automating all grunt work, one pain point at a time, tailoring Crunched to each firms' specific needs." Crunched is an AI Excel analyst that uses Claude and serves management consulting, investment banking, private equity and investment firms. Borge's statement names a goal, which is to automate all of the grunt work, and a way of getting there, which is to take pain points one by one and fit the product to each individual firm.